An online bookshop has one OAuth login service guarding several inventory tools, all exposed as MCP servers. Its platform engineer wants the self-hosted Claude Managed Agents server to know which tools that login service covers.

The mapping belongs in `agent_identity.wag.authorization_servers`, the file-only list behind workload authorization grants, which obtain an agent's access token from an OAuth authorization server. Every entry needs two fields. `issuer` is the issuer URL exactly as the authorization server's metadata states it. `urls` holds the URL prefixes of the MCP servers it protects.

```yaml
agent_identity:
  wag:
    authorization_servers:
      - issuer: https://login.example.com
        urls:
          - https://tools.example.com/stock
```

Prefixes match whole path segments on the same scheme, host, and port. The prefix above covers `https://tools.example.com/stock/count` but not `https://tools.example.com/stockroom`, nor the same path on another port. Writing `https://tools.example.com` with no path would cover every path on that scheme, host, and port.